`Not logged in` is a failure message Claude Code can print during a test against an LLM gateway, and the gateway log separates its three causes:

- **Empty log**: no credential reached the session and no request left the machine. Re-run the `export` commands for the base URL and key in the shell you're testing from.
- **`401` from the gateway naming `x-api-key`**: the gateway expects keys in that header, so switch to `ANTHROPIC_API_KEY`.
- **`401` from `api.anthropic.com` or your provider's endpoint**: fix the provider credential, the one the gateway holds for forwarding requests upstream.